Marco wrote a script that fills demo conversations with sample data before a sales meeting. It ran without errors, yet the changes never showed up, while the chat endpoints he wrote persist everything without any explicit step.

The difference comes from how a service shell built on `anthropics/commerce-agents` writes session records back, as laid out by the commerce-builder plugin's `/scaffold-commerce-agent` command. Two moments trigger the write automatically: the request dependency writes the record back when the request ends, and `stream_turn` writes it back when the stream ends. Routes therefore do not call `save`.

Code that holds a record outside a request gets neither trigger. A fan-out or seeding, like Marco's script, has to call `save` itself. Adding that call to the script after it changes each record is the fix, and his routes stay as they are.